A hiring manager at a small logistics firm works in Claude most of the day and wants first-round conversations with applicants to happen without her sitting in on each call. She wonders whether anything can hold a spoken, back-and-forth interview one person at a time.

Tracy AI Interviewer fits that need. It is Qode's AI interviewer, and it is listed as a plugin in the Claude marketplace at claude.com/marketplace/plugins/tracy-at-qode. The plugin sets up one-to-one AI video and audio interviews. Tracy runs each one as a natural two-way conversation with a single participant. From Claude, the manager can get suggested questions, invite participants after a preview, and read each participant's result. The listing page has an "Add to Claude" link.